**The server's error result for a closed call**

The server's error result is what Claude Managed Agents writes when it closes an async tool call that you have not answered yet. For a custom tool it takes the form of a `user.custom_tool_result` that you did not send, and any later answer is ignored. Your own code is unaffected and keeps running, so look for a result ahead of each step that can't be undone. On a self-hosted worker, a closed call can still be run, so the close is no safeguard there.